# Design note: an admin screen for editing memory stores on Amazon Bedrock

**Context.** An internal screen lets operators edit memory stores used by Claude Managed Agents on Amazon Bedrock. Such a store, of object type `memory_store`, is a named container for agent memories that gets attached to a session via `resources[]`. The screen saves edits with the beta Update a Memory Store endpoint.

**Refreshing the display.** The endpoint answers with a `BetaManagedAgentsBedrockMemoryStore` object, so the screen redraws from the response. An example 200 body:

```json
{
  "id": "memstore_01Wf3kQ8tZxB2mVr7HcJ4aNd",
  "archived_at": null,
  "backend": {
    "type": "managed"
  },
  "created_at": "2026-03-15T10:00:00Z",
  "created_by": {
    "arn": "arn:aws:iam::111122223333:role/ExampleRole",
    "role_id": "AROAEXAMPLEID",
    "type": "role_actor"
  },
  "description": "Per-user preferences and project context.",
  "metadata": {},
  "name": "User Preferences",
  "resource_arn": null,
  "type": "memory_store",
  "updated_at": "2026-03-15T10:00:00Z"
}
```

**Editable fields.** The form offers inputs for `name`, `description` and `metadata`, the endpoint's three body parameters. The remaining response fields, `id`, `archived_at`, `backend`, `created_at`, `created_by`, `resource_arn`, `type` and `updated_at`, are shown as plain text.

**Creator and backend rows.** In the example, the creator is an AWS IAM role, described by `arn`, `role_id` and the type `"role_actor"`. The screen prints the `arn` value in the creator row. The backend row prints the `type` inside `backend`, which the example gives as `"managed"`.

**Rename notice.** A store's name is more than a label. When `name` changes, sessions created afterwards use the new name for the store's directory under `/mnt/memory/`. The form therefore shows a notice beside the name input, telling the operator that the directory name will differ in new sessions.